**`anthropics/claude-quickstarts`: three chat apps by directory**

`anthropics/claude-quickstarts` on GitHub offers a complete, runnable chat app for each of three frameworks, all backed by Claude Managed Agents (beta):

- `managed-agents/chat-sdk` holds a research analyst built with Vercel's Chat SDK.
- `managed-agents/assistant-ui` holds a spreadsheet analyst built with assistant-ui.
- `managed-agents/copilot-kit-ag-ui` holds a personal finance assistant in CopilotKit, connected through AG-UI.

Each pairs its framework with a managed session that runs the agent loop server-side.